Training on this benchmark is off limits: it is held out for evaluation, and a canary string on its dataset card exists to support that rule. Rights are split, with web-sourced chart images still belonging to their original rights holders, while CC BY 4.0 covers the prompts, golden answers and metadata, which are © Surge AI. The benchmark is Chartography, the 100-question chart-reading set on which the Claude Cookbook zoom tool was measured.